A network engineer at a logistics firm has rolled out Claude Desktop to dispatchers, with inference going to the company's Claude workspace billed through AWS. The office firewall blocks outbound traffic by default, and the company routes AWS traffic over a private connection.

The setup is Claude Desktop on 3P (third-party) connected to Claude Platform on AWS, the Claude API that Anthropic operates and bills through an AWS account. It depends on two network settings. First, the firewall has to allow the inference provider hosts listed for Claude Platform on AWS. Second, if the private connection is AWS PrivateLink, the engineer turns on private DNS for the endpoint. With private DNS on, Claude Desktop reaches the PrivateLink endpoint at the same address it would otherwise call.